# Questions from Claude Code users about Claude Tag

**Is Claude Tag a different agent from Claude Code?**
The engine is the same. What differs is where the work runs. Tagging `@Claude` in Slack with a task starts a session in a sandbox configured by your organization, on the same infrastructure that runs Claude Code on the web. The session doesn't run on your own machine.

**Will my `~/.claude` directory come along?**
No. The sandbox can't read your machine, so `~/.claude`, your personal `settings.json`, your shell environment and the MCP servers that you configured locally never load into a Claude Tag session.

**Does using Claude Tag break my local setup?**
Those settings still apply whenever you run Claude Code in your terminal.

**What replaces them in Slack?**
For most local settings, an admin sets a counterpart for the whole channel. A few settings have no counterpart at all.

**Which one lacks a counterpart, for example?**
Effort level. Claude Tag offers no way to configure it, and each session runs at its model's default effort.

**Can I set an environment variable for my sessions only?**
There is no per-person environment to customize. An admin sets environment variables on the environment that the channel's sessions run on, and every session in the channel reads them.

**Can an admin put my API token in one of those variables?**
Ask for a connection instead, which is an admin-set link to a service that holds its credentials. Environment variable values are readable in every session on the environment, so they are the wrong place for secrets.